**What an older MCP client does with a TTL field**

A Model Context Protocol (MCP) client written before caching hints existed may receive a result like this from an updated server:

```
{ tools: [...], ttlMs: 300000 }
```

The client skips `ttlMs`, the time to live in milliseconds, because it does not recognize the field. Extra properties are allowed on MCP result objects thanks to `[key: string]: unknown` on the `Result` base type. SEP-2549 "TTL for List Results", created 2026-04-09 and Final, gives this as part of its backward-compatibility case; later protocol changes are in the current specification.